A help desk technician at an architecture firm gets a ticket: a designer says she switched on the option for Claude to remember things, yet nothing seems to carry over. He wants to know whether her change was actually saved.

The Compliance API activity feed, `GET /v1/compliance/activities`, can show this. He looks for a `claude_user_settings_updated` activity whose `updates` array contains an `EnabledSaffron` entry. Despite the odd name, it means the user's own memory setting changed in the organization the event names. Changes to `enabled_saffron` are recorded when the setting is saved for one organization.

Two cautions shape his reply. A missing or null value doesn't mean off: her stored settings don't decide the matter, so the default applies. The organization's settings can also keep memory off whatever she chose, so he should check those too.